Onboarding scripts at a smart-thermostat company set up Claude Code on each new laptop. The developer who owns them must decide which credentials to use, and an engineering manager has asked for metrics logging to be turned on. The company already holds legacy zero data retention (Legacy ZDR).

Both choices affect coverage. Legacy ZDR applies to Claude Code when it runs with API keys from a Commercial organization, which means an organization under Anthropic's Commercial Terms of Service as distinct from a consumer Claude account. The script should therefore use keys from the company's own ZDR-enabled organization. Metrics logging carries an exemption: once it is enabled in Claude Code, productivity data such as usage statistics is outside Legacy ZDR and may be retained. The developer tells the manager about that exemption before switching logging on.